Choosing a research method means weighing what it suits, how many participants it needs and how long it runs. Those three attributes, under the column headings "Best For", "Sample Size" and "Time", are set out for six methods: A/B testing, diary studies, card sorting, surveys, usability testing and user interviews. This comparison appears in the Research Methods table of user-research, a skill in the Design plugin that Anthropic publishes in its knowledge-work-plugins GitHub repository.